Every model in the current Claude lineup can decide how much to think under the guidance of effort, and so can the legacy Claude Opus 4.6, yet the qualifiers differ. Claude Haiku 5.5 has no qualifier. Claude Opus 4.6 has a note that extended thinking, the manual `budget_tokens` mode, is deprecated. For Claude Sonnet 5.6, Claude Opus 5.6, and Claude Fable 5.2, the capability is marked as always on. Its name in all five cases is adaptive thinking.